**Some Claude Tag options on a channel have no matching field in the API. Surely read-only mode greys those out as well?**

It doesn't. A Claude Tag setting that the Claude Tag API (beta, Claude Enterprise only) doesn't manage stays changeable while read-only mode is on. An organization owner can change it, and so can other people who are able to save that setting on a channel.

There is a side effect to know about. Saving an allowed setting on a channel can set that channel up in Claude Tag. If a teammate saves such an option on a channel that you never configured, the channel can then appear in the API's list of channels.